For building dreaming systems, one Code with Claude session is presented by its own description as extremely practical, with missteps included in its coverage. The dreaming infrastructure in question belongs to Hex and is said to convert end users' interactions with agents into trusted data context that the data team validates. Going by its claude.com page address, the session is titled "Do agents dream of data models".